Two teachers at the same school ask Claude, in a Chat conversation in Claude Desktop on third-party (3P), to set up a recurring Monday job that drafts a weekly summary. It works for one of them and not for the other.

The likely difference is the app version. Before Claude Desktop 20.24353.0, Claude in Chat cannot create or run scheduled tasks, and it cannot list the ones that exist. In Claude Desktop 20.24353.0 or later, Claude can list scheduled tasks. It can also create, change, run, and delete them, provided that the user approves each step.

The teacher on the earlier version needs 20.24353.0 or later to manage scheduled tasks from Chat, and should then expect to approve every creation, change, run, or deletion.